**One agent, many members**

Should a fitness-coaching app with thousands of members define one agent or thousands? The coach behaves identically for everyone, yet it has to read each member's own workout-tracker account.

With Claude Managed Agents (beta, header `managed-agents-2026-04-01`), one is enough. A vault is the collection of third-party credentials tied to an end user, and the reference to it is a per-session parameter, given by ID when the session is created. That splits the work across two resources. The `agent` resource is where the developer manages the product, here the coach. The `session` resource is where the developer manages users: a session for Priya references Priya's vault, and a session for Tomás references his. A new member calls for a new vault and new sessions, while the `agent` stays as it is.